Rebuilding Claude's access to a payroll API, an admin named Olu scrolls the dropdown looking for the organization-wide group the connection used to belong to. It isn't there.

In Claude Tag's **Connect an authorization server** dialog, the **Access bundle** list doesn't offer every bundle. It leaves out, for example, the **Organization** bundle and the bundles Claude Tag makes for one channel, workspace or connector. A server that lived in one of those has to go into another bundle when it is connected again.

Moving it has two effects. The `profile_id` in the server's tokens changes, and where the connection applies can change too, because a connection applies wherever its bundle applies. Olu's next step is to create a bundle for this server alone and give it only the places where the connection applied before.